Transcribing a box of scanned parish registers takes minutes, so a genealogy app's agent now answers that call at once and delivers the text later. The developer wants to know which of the app's requests count as using this behavior under Claude Platform's data handling terms.

The behavior is async tools on the Messages API, and two signs identify a covered request. A `/v1/messages` request is covered if it uses the wait tool, which Claude calls when it has nothing to do until a result arrives. It is also covered if it carries a tool result with `status: "running"`, which leaves a call open.

Such requests are eligible for zero data retention (ZDR), with restrictions for Covered Models. That eligibility doesn't apply on a message thread, because message threads aren't ZDR eligible. The requests are not eligible for HIPAA.